An author preparing a Model Context Protocol (MCP) Specification Enhancement Proposal (SEP) can expect questions in four areas. Does the proposal fit the roadmap and the design principles? Does it have community support and consensus? Does it benefit the MCP ecosystem? What does the working prototype show? These are the considerations that the Core Maintainers weigh in their formal review of a SEP.